**Decision guide: API, connector, or webhooks for Claude Security findings?**

Claude Security, in beta for Claude Enterprise accounts, lists a Project's open vulnerabilities on its Findings tab. Teams that want those findings elsewhere have three ways to connect their tools: the Claude Security API, the Claude Security connector, and webhooks. The right one depends on what should happen to the finding.

**Should triage and status live in a tool the team already uses?** Choose the Claude Security API. It pulls findings into ticketing, vulnerability management, and reporting tools, and findings can be resolved from those tools as well. Before using the API, create a personal access token in Claude Security settings.

**Is an engineer about to fix a specific vulnerability?** Choose the Claude Security connector. It lets the engineer bring up the finding in Claude or Claude Code, make the fix, and resolve the finding, all within one session.

**Does the team need to hear about new findings as they appear?** Choose webhooks. You create them in Claude Security settings, and they push new-finding events to your own systems in real time. Connected to a tool like Slack or Jira, they let triage begin without anyone checking the dashboard.

| Need | Use |
|---|---|
| Track and resolve findings in ticketing, vulnerability management, or reporting tools | Claude Security API |
| Fix and resolve in a single Claude or Claude Code session | Claude Security connector |
| Get real-time notice of new findings | Webhooks |